**Worked example: an Enterprise trial of Claude in Chrome**

Priya is an Owner of an Enterprise organization that uses custom roles. She wants the operations team to try Claude in Chrome, the extension that lets Claude read, click, and navigate websites, before anyone else does.

She begins with the two settings that control access. The first is the organization-level toggle, which she confirms is on. The second is a per-role capability that admins can grant or withhold; it applies to her organization because it is on Enterprise with custom roles. She grants it to the operations role.

Next she builds a restrictive allowlist, so that Claude is limited to a few specific sites the team trusts.

For distribution she could let people install the extension themselves from the Chrome Web Store. She chooses managed deployment instead and has IT deploy it to the operations group from the Google Workspace admin console; MDM would also have worked. IT controls limit which employees can install it during the trial. IT also deploys the `forceLoginOrgUUID` Chrome enterprise policy, which limits the organization the extension can be used with.

Pilot users receive the article "Use Claude in Chrome safely."

Later, the organization enables 1Password for Claude, the integration in which 1Password fills sign-in credentials on the page. Eligible users then see it in Claude Desktop. Priya tells them it takes a Mac with the 1Password desktop app, the 1Password browser extension, Claude Desktop, and Claude in Chrome all installed.

She collects the team's feedback and widens access over time.